Someone in Claude who wants to add a connector, look up a skill, and manage a plugin used to move between three tabs, one for each kind of item. Those tasks now happen on one screen called the Plugins page. If the Customize label is missing from the sidebar, the chat menu, or settings, it has been renamed Plugins in each of those spots. Team plans get the change gradually from November 30, 2026, with Enterprise plans later; Free, Pro, Max, and Ultra plans have it already.